**Project sharing in Claude**

Project sharing lets a user give other members of their organization access to a Claude project. It is available only on Team and Enterprise plans, and only for classic projects. Projects on the new version of Claude projects (beta) can't be shared with other members. Inside a shared classic project, multiple members can contribute documents, create chats, and work together in the same project environment.